**How big is Windsurf? Users, customers, volume?**

Anthropic's case study on Windsurf, the AI coding platform that uses Claude, gave three figures for its scale. Windsurf had 800,000+ active users and 1,000+ enterprise customers, and with Claude it processed over 100M tokens per minute. These numbers describe Windsurf as of that case study, which covers the company's AI-native IDE (Integrated Development Environment) and Cascade, its AI coding agent.